Priya leads a two-person mobile team at a tutoring company, and she has been asked to put live video meetings inside their iPhone app. Before anyone writes code, she wants to know how to divide the work into parts.

The Zoom plugin, a partner-built Claude plugin in Anthropic's knowledge-work-plugins repository, has an iOS architecture guide in its Meeting SDK skill that describes four layers for such an app:

1. A UIKit/SwiftUI app layer.
2. A meeting orchestration layer.
3. An SDK adapter layer.
4. A backend signature/token service.

Priya can use these four as the headings of her plan. The guide's reasons for the split are that security-critical logic stays on the server, the ordering of delegates and events becomes more stable, and drift caused by upgrades is easier to isolate.